**`expose_download_paths` / `exposeDownloadPaths`**

`expose_download_paths` (TypeScript: `exposeDownloadPaths`) is a file policy option for the browser toolset, in beta in Anthropic's Python and TypeScript SDKs. It governs whether a download's `path` appears in the browser's state report. Setting it to true is necessary but not sufficient: the file must also be inside the policy's download directory. If either condition fails, the SDK leaves `path` out.